**What is a "decision model" in AI Fluency for Scientists?**

*Saw the term in the Claude Academy course. Is it some kind of machine learning model I have to train?*

No training is involved. In AI Fluency for Scientists (beta), a decision model is simply a table that describes a choice. It has three ingredients: the criteria for the choice, a weight for each criterion that says how much it counts, and a score for every option. If you were choosing between journals for a submission, the table would list what matters to the choice, how heavily each factor counts, and how each journal scores. In lesson 19 you ask Claude to build such a table, and then you make the decision yourself.